**Is there somewhere I can read how other companies use Claude, ideally narrowed down to ones like mine?**

Yes. Anthropic keeps a customer stories page at claude.com/customers, which collects stories of organizations putting Claude to work. You can narrow the list with four filters: industry, product, company size and region. A reader at a small firm could filter by company size, for instance, while someone weighing a particular Claude offering could filter by product instead. The titles listed there include "Pictet turns weeks of work into hours with Claude Code" and "How Blank Metal, a lean professional services firm, runs on Claude Cowork," so the collection covers more than one Claude product.